**Q: How do I make Claude Desktop accept logins only for our org? We actually have two.**

Use `forceLoginOrgUUID`, a system policy key for Team and Enterprise administrators that defaults to null. It requires login to belong to a specific organization, and login fails if the authenticated account isn't in a listed one. A single UUID string also pre-selects that organization during login. An array of UUIDs accepts any listed organization, with no pre-selection.

For two organizations, save a JSON array as a single string value. On Windows that means REG_SZ, not REG_MULTI_SZ:

```powershell
New-ItemProperty -Path 'HKLM:\SOFTWARE\Policies\Claude' -Name forceLoginOrgUUID -PropertyType String -Value '["<uuid-1>","<uuid-2>"]' -Force
```

Claude Desktop reads the setting at launch, so quit and reopen the app after a change.